# Which Terraform block fits a Claude Tag job?

The Anthropic Terraform provider covers Claude Tag (beta API, Claude Enterprise organizations only) with three resources and eight data sources. Resources change things, and data sources read them.

**To set up, configure, or remove a Slack channel,** use the `anthropic_beta_claude_tag_slack_channel` resource. It identifies the channel by Slack's own workspace and channel IDs, given in the `slack` argument.

**To control a Slack workspace's settings,** use the `anthropic_beta_claude_tag_slack_workspace` resource. Its `id` argument takes the Claude Tag ID, which starts with `slws_`.

**To attach a Bundle to a channel or workspace,** use `anthropic_beta_claude_tag_bundle_target`. That attachment is called a Bundle target.

**To create the Bundle or connect the workspace,** go to claude.ai. No resource does either. The similarly named `anthropic_workspace` resource is for Claude Platform workspaces.

**To read what exists,** choose a data source by whether you want one item or a list:

| One item | A list | What the list holds |
| --- | --- | --- |
| `anthropic_beta_claude_tag_slack_channel` | `anthropic_beta_claude_tag_slack_channels` | Channels set up in a workspace |
| `anthropic_beta_claude_tag_slack_workspace` | `anthropic_beta_claude_tag_slack_workspaces` | Your workspaces that are set up |
| `anthropic_beta_claude_tag_bundle` | `anthropic_beta_claude_tag_bundles` | Your organization's Bundles |
| `anthropic_beta_claude_tag_bundle_target` | `anthropic_beta_claude_tag_bundle_targets` | A Bundle's targets |

Bundles appear among the data sources but have no resource, so Terraform can read a Bundle and attach it without being able to make one.

Before writing any resource block, look up its arguments and attributes in the Terraform Registry under `anthropics/anthropic`. Settings that the Claude Tag API represents as objects, `guest_policy` among them, are written differently in Terraform.